Fabricated data and unsupported estimates are ruled out when a pitch deck template asks for figures that are missing. The permitted responses are to raise the gap with the user for review, label the area "Data not available" and explain why, look for further sources where that is appropriate, or suggest changing the template when the data does not exist. This rule and its four options are set out in `slide-templates.md`, the content mapping reference of the Pitch Agent plugin's pitch-deck skill in the anthropics/financial-services repository.